**Automatic retries for unloaded messages in web sessions**

When a cloud session or Remote Control session in Claude Code on the web had not loaded all its messages, the page began, in most cases, to continue attempting the load on its own, without the person clicking anything. This improvement dated from December 3, 2026, in Claude Code 2.1.336. It applied to sessions showing the notice "Some messages may be missing".